**Q: I manage my Anthropic setup with Terraform. Is there a way to pull in a list of skills so my configuration can refer to them?**

Yes. The Anthropic Terraform provider, installed from the source address `anthropics/anthropic`, includes a data source called `anthropic_skills`. It fetches a list of skills and returns them in `items`, a read-only attribute whose type is an Attributes List, so each entry is an object describing one skill. The data source takes two arguments, `max_items` and `source`. Both are optional, which means an empty block is enough:

```hcl
data "anthropic_skills" "all" {}
```

The provider is in public beta, and Anthropic notes that there may be breaking changes that require updates to your configuration as development continues.